# Troubleshooting: Claude still uses Desktop's tools after you blocked them

This entry is for administrators who tried to stop Claude from using the tools that Claude Desktop adds to Code tab sessions and still see those tools being called.

**Cause 1: the block uses the MCP server lists.** An entry in `deniedMcpServers`, or an omission from `allowedMcpServers`, does not block Desktop's own tools. Move the restriction to permission deny rules, which are entries such as `mcp__terminal` or `mcp__Claude_Browser` under `permissions.deny`, and place them in the managed settings that reach the session.

**Cause 2: only SSH or WSL sessions are affected.** The rules have to reach the place where the session runs. An SSH session needs them in the managed settings that apply on the remote machine. A WSL session needs your managed settings extended to WSL.

**Cause 3: Desktop has gained a server that your list doesn't name.** Claude Desktop can add servers later, so a list that was complete when you wrote it can fall behind. Look at `tool_decision` events and read the `mcp_server_name` value in them. Add one deny rule for each new Desktop server you find.

**Cause 4: the rule copies the name literally.** A server name can contain a space or a `.`, and each of those characters has to become `_` in the deny rule. As a made-up illustration, a server reported as `Example Tool.v2` would be denied with `mcp__Example_Tool_v2`.